**General design question about HIPAA and private MCP servers.** *If an app has to be HIPAA eligible, does routing Claude's tool calls through an MCP tunnel help it get there?*

It does not. MCP tunnels on Claude Platform, which connect a workspace to private Model Context Protocol (MCP) servers, carry the HIPAA status "Not eligible," and that status applies to the `/v1/tunnels` endpoint. An application that must be HIPAA eligible therefore cannot rely on tunnels for that eligibility.

What a tunnel provides is connectivity: it carries encrypted traffic from Anthropic to a proxy inside your network, which routes each request to the right MCP server. The feature is in research preview, and it is also not eligible for zero data retention.